**`cache_control` markers and thinking blocks**

A `cache_control` marker says where to cache in a Claude API request. It isn't content that Claude reads, so the prefix check doesn't count it as a change. The prefix check is the comparison that models with preserved thinking, including Claude Opus 5.6 and Claude Opus 5.5, apply to thinking blocks sent back to them: it fails when `system`, `tools`, or an earlier message changed after Claude produced a block. A request whose only difference is its `cache_control` markers doesn't fail that check.